The **In review** label appears on the application's page in Anthropic's Verification Portal after a company submits its Enterprise Frontier Safeguards (EFS, in beta) application from a software vendor's link. A different outcome is possible at this point: a message saying that the organization isn't eligible yet. That message means the portal did not send the application. Anthropic therefore makes no decision on it, and none will follow.